Exploit development, offensive tool development, adversary emulation, red teaming, and authorized penetration testing belong to one tier of Anthropic's Cyber Verification Program (CVP). A penetration testing firm, or an in-house red team with mainly offensive work, can apply for it as an organization on Claude Enterprise or the API. Individuals are not eligible, and approval reaches 75 users at most. The tier with this scope and cap is called Red Team Access.